**Which JWT conditions are enough for a federation rule**

Three settings fail to qualify as a federation rule's only condition on the verified JWT (JSON Web Token): an `audience` value, a `subject_prefix` that is only a wildcard like `*`, and a `claims` entry for `iss` equal to the issuer's own `issuer_url`. A rule needs a `subject_prefix` that is more than a wildcard, a `claims` map of exact-match pairs, or a `condition` expression. All of these fields sit inside the `match` argument of `anthropic_federation_rule`, a resource in the Anthropic Terraform provider (public beta).

```terraform
match = {
  subject_prefix = "repo:my-org/my-repo:ref:refs/heads/main"
}
```